To see from telemetry where Claude Code's managed settings came from and what state the policy helper is in, there is an OpenTelemetry event for it. Setting `OTEL_LOG_MANAGED_SETTINGS=1` extends the event with the settings in redacted form and with digests. Release 2.1.274 of Claude Code (September 17, 2026) introduced this event under the name `claude_code.managed_settings_resolved`.